Ready to let Claude deploy from a Slack channel without being stopped, Kenji sits down expecting to write a config file with command patterns. His first draft in plain words says only that deployments are fine.

No special syntax is needed, but the draft is too broad. A Claude Tag auto mode allow rule, which pre-approves an action so the permission checker doesn't stop it, is one plain sentence describing work approved in a scope (a channel, a workspace, or the organization). For example:

```
Deploying to our staging cluster from a session in this channel is a normal, approved workflow.
```

Allowed actions run without anyone approving them in the moment, so Kenji's sentence should name the tool, the action, and the environment it allows. A rule that unlocks a sensitive system belongs on the narrowest scope that needs it, such as a single channel instead of the workspace.